**Build and explain compared: two skills of Automation Anywhere Code**

The Automation Anywhere Code plugin for Claude has four skills: build, explain, improve and onboarding. Two of them, build and explain, move in opposite directions between documents and working automation.

| | build | explain |
|---|---|---|
| Starting point | A plain-language description, or a design document (PDD or SDD) | An Automation Anywhere Process and everything it calls |
| Result | An Automation Anywhere solution | A full Process Design Document in markdown |
| Defining condition | Works directly in Control Room through its API | Written from the saved code alone |

The build skill turns a description into a solution. What the plugin builds are Processes, with forms, approvals, decisions and AI agent steps, which call API Tasks and TaskBots for Windows/macOS. Its listing also names AI Skills, AI Agents, Document Automation and schedules as things the plugin handles.

The explain skill turns a solution into a description. Its document covers the process flow and every decision in the Process, and its reach extends past the Process itself to everything that the Process calls. Because the text is written from the saved code alone, it describes what was saved in the Process.

A Process Design Document therefore appears on both sides of the comparison. For build, a PDD is one accepted input alongside an SDD or plain language. For explain, it is the output.